**Q: I was browsing Anthropic's oncall-kit repo on GitHub and found what looks like a real outage log, INC-2036. Did that incident happen at Anthropic?**

No. The file `test-fixtures/corpus/threads/INC-2036.md` is a made-up incident thread, and its heading says so: "INC-2036 — 2026-05-24 (FICTIONAL — test fixture)". It imitates an on-call conversation from alert to resolution. At 11:17, alerts-bot reports `deploy-error-rate` firing, and an invented engineer, Priya Shah, picks it up. She lists her investigation steps: error rate by release tag, a diff of the release against the previous one, and the canary results in the pipeline. She records the root cause as "config-only deploy flipped feature flag default," gives the fix as a config revert, and asks Jordan to perform it. At the +21m mark she reports metrics back to baseline and resolves the incident.